On cooking weeks, Rob, an electrician, flips between a recipe and his iPhone's grocery list, copying ingredients one by one, and still forgets to stop at the store on the drive home.

Claude for iOS can add to-do or shopping items directly to an existing list in the Reminders app. It pulls specific pieces out of longer content and reorganizes them for a new purpose, so a recipe becomes a shopping list saved on the phone. With the recipe in the conversation, Rob sends: "I'm making this recipe this week. Create a shopping list with all the ingredients I need, organized by store section, and add the items to my grocery list in my Reminders app. Then, add a reminder to go to the grocery store after work."